**Four mistaken beliefs about tools and JSON in the Claude Messages API**

**"A tool name can be any string."** Names such as `get weather` or `weather.get` don't qualify. A client tool's `name` must fit `^[a-zA-Z0-9_-]{1,128}$`: letters, digits, underscores and hyphens, from 1 to 128 characters. The name sits beside a plain text `description` and an `input_schema` in a definition listed under the request's top-level `tools` parameter.

**"A description only needs to say what a tool returns."** A good one also sets boundaries. The description for a `get_stock_price` tool says that it gives the latest trade price in USD, but adds that the ticker must belong to a publicly traded company on a major US exchange like NYSE or NASDAQ. It ties the tool to questions about a specific stock's current or most recent price, and states that no other information about the stock or company comes back.

**"A model either always or never accepts a forced tool call."** The thinking mode matters too. Claude Haiku 5.5 accepts `"tool_choice": {"type": "tool", "name": "get_weather"}` and calls `get_weather`. Under manual extended thinking (`thinking: {"type": "enabled"}`), however, forcing is unavailable on every model. The alternative is `auto` plus prompt wording on when to use the tool.

**"A JSON schema means every response holds complete JSON."** Structured outputs is the feature for responses that follow a schema, sent like this:

```json
{
  "output_config": {
    "format": {
      "type": "json_schema",
      "schema": {
        "type": "object",
        "properties": { "city": { "type": "string" } },
        "required": ["city"],
        "additionalProperties": false
      }
    }
  }
}
```

Look at `stop_reason` before parsing. With `end_turn`, take the JSON from the last `text` block. With anything else, it can be incomplete or not there.